# 429 responses and overloaded models in scheduled runs

A 429 response to a scheduled run in Claude Desktop on third-party (3P) is handled according to the app version. Version 20.24353.0 or later retries it up to three times, except when the error names a cause that lasts longer, such as a spend limit or a daily quota. Versions before 20.24353.0 don't retry a 429 at all. Model overload has its own handling: from version 20.10192.0, a run whose model is overloaded first tries other models on the deployment's model list.